Priya, a tenant administrator at a municipal water utility, had two similar metadata files in her downloads folder, one from a test environment and one from production. After setting up agency logins for Claude for Government, she isn't certain which file she used.

The single sign-on card on the Identity and access page gives her a way to check. Once SAML is active, the card displays two values that Claude for Government extracted from the pasted metadata: the Entity ID and the SSO URL. Priya compares them with the values for her production identity provider to confirm that the connection points where she expects. These values come from the document in the **IdP metadata XML** field, so a mismatch tells her that she pasted the wrong file.